Finding SKILL.md files with frontmatter that does not parse became possible for a bare `.claude/skills` directory in Claude Code 2.1.233, released on August 14, 2026. Frontmatter is the metadata block that opens each such file. The command that gained this check and reports the failing files is the following:

```
claude plugin validate
```